"It feels better with it on" is all Rafael can tell his manager about the Claude plugin he built for writing support replies. She wants evidence that the package changes the results.

Claude Code, Anthropic's command-line coding tool, provides a comparison:

```bash
claude plugin eval
```

Rafael writes the eval cases himself, for example a set of typical support tickets. The command runs those cases and compares Claude's results with the plugin against its results without the plugin, which is the side-by-side his manager asked for.

The runs have a cost. Each one is a real model call, and it counts against his plan's usage or his API bill. Rafael should keep that in mind when deciding how many cases to write and how often to rerun them.